**I thought Microsoft Foundry only had classifier refusals on a handful of Opus, Sonnet and Haiku models. We use the Anthropic-hosted option. Can I ignore Fable and Mythos?**

Don't ignore them. The short list you remember belongs to Microsoft Foundry (hosted on Azure). On Microsoft Foundry (hosted on Anthropic), the Messages API has classifier refusals available on 12 models: Claude Fable 5.2, Claude Mythos 5.2, Claude Fable 5.1, Claude Mythos 5.1, Claude Fable 5, Claude Mythos 5, Claude Opus 5.6, Claude Opus 5.5, Claude Opus 5, Claude Sonnet 5.6, Claude Sonnet 5.5 and Claude Haiku 5.5.

For each of these, a safety classifier that checks requests and responses can decline a request. The response then has HTTP status 200 and `stop_reason` set to `refusal`, with no answer or a partial one.